A novelist tracks chapters and revision chores in Evernote. Before connecting it to Claude, he wants the actual list of actions that can touch his drafts and to-dos, including whether anything can be deleted and brought back.

The Evernote plugin's listing in the Claude marketplace names its tools. For notes, they include `create_note`, `get_note`, `edit_note`, `delete_note`, `restore_note` and `move_notes`. For tasks, they include `create_task`, `get_task` and `delete_task`. Deletion therefore appears for both notes and tasks, and notes have a restore tool. The listing says the Evernote MCP server, which connects the account to AI tools, can restore anything that ends up in the trash. It also says the server can fetch a note's full content, tags and attachments, update titles and bodies, move notes between notebooks and create tasks inside notes.